**`may not have been removed` (Claude Code MCP error)**

The wording `may not have been removed` is what Claude Code prints when `claude mcp remove` targets a Model Context Protocol (MCP) server in the `user` or `local` scope and `~/.claude.json` can't be read back to confirm the removal. The message closes with `then remove the server again if it is still listed`. A reason appears in parentheses, and one reason needs care: when it reads `the file was not found`, the server may still be configured.